**The Admin API for Claude Enterprise organizations**

Two kinds of organization can use the Admin API: Claude Console and Claude Enterprise (claude.ai). A claude.ai Team plan organization has no access. An individual Console account can't create an Admin API key until it sets up an organization at `platform.claude.com/settings/organization`.

Claude Enterprise differs from Console in both credential and reach. Its credential is an Enterprise Admin API key, which is created in claude.ai. Among the core Admin API endpoints, three groups apply to it: members, invites, and organization info. Core areas such as workspaces and API keys fall outside that list.

Enterprise organizations can call further APIs beyond those core groups:

| API or endpoints | Enterprise-only? | Beta? |
| --- | --- | --- |
| Groups | Yes | Not marked beta |
| Custom-role reads | Yes | Not marked beta |
| Claude Academy enrollments | Yes | Not marked beta |
| Spend Limits API | Yes | Not marked beta |
| Plugins API | Yes | Not marked beta |
| Claude Tag API | Yes | Beta |
| Project tag endpoints | Yes | Beta |
| Claude Code Managed Settings API | Yes | Beta |
| IP allowlist endpoints | No, Claude Console organizations have them too | Beta |

For usage and cost tracking, an Enterprise organization can also call the Usage and Cost Analytics API. It is in beta and takes a key with the `read:analytics` scope. This is the newer route to such data, and the Usage and Cost API is its legacy counterpart.